**`minimumVersion`: type, default and scope**

Claude Code's `minimumVersion` key, which keeps updates from installing a version below the one given, takes a string version number such as `"2.1.323"`. It is unset by default, and Claude Code ignores a value that isn't a valid version. Any settings file accepts it: user (`~/.claude/settings.json`), project (`.claude/settings.json`), local (`.claude/settings.local.json`) or managed, meaning the settings an organization deploys. In managed settings it pins an organization-wide minimum that user and project settings can't override.